An industry specialist who reviewed the company background research notices that the final report repeats it nearly word for word. She wonders whether Claude cut a corner.

The repetition is intended. The initiating-coverage skill, in the equity-research plugin of anthropics/financial-services, treats content reuse as critical in its Task 5 quality checklist. The Company 101 sections, pages 6-17 of the report, are copied from the Task 1 research document almost verbatim, with only formatting changes, and are not rewritten. Claude's new writing effort goes to the quantitative sections instead: financial analysis, projections and scenarios. The skill lists rewriting the 6-8K words from Task 1 among the common pitfalls to avoid.